**"Yes" in the Claude API feature eligibility tables**

"Yes" marks a Claude API feature as fully eligible under a data handling arrangement. It sits alongside two other values, "Yes (qualified)" and "No", in tables that rate features for legacy zero data retention (Legacy ZDR), Enterprise Frontier Safeguards ZDR (EFS ZDR, in beta) and HIPAA readiness. For Legacy ZDR the value carries a condition: with a Covered Model, such as Claude Opus 5.6 or Claude Mythos 5.2, "Yes" holds only if the organization qualifies to use that model under Legacy ZDR.